"Invalid signature" is an error on Zoom Team Chat webhooks that the Zoom plugin's Team Chat webhook guide (anthropics/knowledge-work-plugins) attributes to a wrong secret token. The secret token is the value the chatbot server uses to calculate the expected signature of each incoming webhook, and the guide's code reads it from an environment variable:

```javascript
const secretToken = process.env.ZOOM_VERIFICATION_TOKEN;
```

The fix the guide gives is to verify that `ZOOM_VERIFICATION_TOKEN` matches the value in Zoom Marketplace.